After moving a nonprofit's website to a new design, its volunteer webmaster suspects something broke. He wants a health check of the site's pages, and he also wants to see which other websites point to the organization.

OpenSEO, a search engine optimization plugin for Claude in the Claude marketplace, lists tools for both needs. Three deal with site audits, which are reviews of a website:

- `get_audit_issues`
- `get_audit_pages`
- `get_audit_status`

Two deal with backlinks, the links that other sites make to yours:

- `get_backlinks_overview`
- `get_backlinks_profile`

The audit tool names point to issues, pages and status, while the backlink tool names point to an overview and a profile. Site audits and backlinks are both among the tasks the OpenSEO listing says users can do.